**A home-built server that never loads**

Nadia, a technical writer, built a small MCP (Model Context Protocol) server that gives Claude Code access to her drafts folder. She gave it the obvious name, `workspace`. Claude Code skips it and prints:

```text
"workspace" is a reserved MCP server name and was not loaded
```

The message concerns the server's name. Claude Code reserves certain MCP server names, such as the names of its built-in servers, and doesn't load a server that uses one. The quoted name at the start of the message identifies which of her servers is affected.

To fix it, Nadia renames the server in the place where she defines it, for example from `workspace` to `my-workspace`. Since `workspace` is not the only reserved name, she reads the same message the same way for any other server it names.